**`new Anthropic()` in the TypeScript SDK**

`Anthropic` is imported from the `@anthropic-ai/sdk` package, the Anthropic TypeScript SDK, and calling `new Anthropic()` creates the client that talks to the Claude API. Two lines set it up:

```typescript
import Anthropic from "@anthropic-ai/sdk";

const client = new Anthropic();
```

The resulting `client` object is what requests are sent through, using `client.messages.create`. No API key is written in these lines. The key is kept in an environment file such as `.env.local` so that it stays out of version control.